**Reviewing a schema for patient data**

Keeping protected health information (PHI) under HIPAA safeguards depends on where it sits in a request to Claude. In a prompt or a response it is protected. Written into a JSON schema definition, it breaks the condition attached to the HIPAA eligibility of Claude structured outputs. A review of the schema should look at four places: the names given to properties, the allowed values listed under `enum`, fixed values set with `const`, and regular expressions in `pattern`. PHI found in any of them has to be removed from the schema.